Tomás, a technical writer, keeps a folder holding instructions for editing release notes plus a style checklist. An engineer offers to serve it from the team's Model Context Protocol (MCP) server, and Tomás asks whether he has to learn some MCP-specific file format first.

He doesn't. In the MCP Skills extension (`io.modelcontextprotocol/skills`), a skill is a directory that contains a `SKILL.md` file and, optionally, supporting files, and it follows the Agent Skills specification at agentskills.io/specification. The extension itself defines how skills are discovered and retrieved over MCP.

Tomás puts his instructions in `SKILL.md`, which must begin with YAML frontmatter containing `name` and `description`. The directory's final path segment must match `name`:

```
release-notes/
  SKILL.md
  references/checklist.md
```

The checklist is an optional supporting file. A directory holding only `SKILL.md` would also count as a skill.